Two developers at a parcel delivery firm are arguing in code review. Jonas says a rejected argument should come back as a low-level error, Aiko says it belongs in the tool's reply, and both quote the same Model Context Protocol (MCP) specification.

MCP proposal SEP-1303 (created 2025-08-05, Final) found the tool error-handling guidance in the 2025-06-18 specification ambiguous. "Invalid arguments" were to be treated as a Protocol Error, a standard JSON-RPC error, while "Invalid input data" was to be a Tool Execution Error, a tool result with `isError: true`. The proposal said this ambiguity led to inconsistent implementations in which valuable error feedback was lost.

SEP-1303 resolves it Aiko's way: all tool argument validation failures are Tool Execution Errors, since only those are forwarded to the model. Because the proposal is a historical record, the pair should confirm against the current specification and its changelog.